Storing instructions for Claude in a Slack channel starts with two Slack IDs. The workspace ID (such as `T01ABCD2EFG`) is `slack.workspace_id` in the list of connected workspaces, and the channel ID (such as `C05HJKL6MNP`) appears in the channel's details in Slack. Sending them returns a `slack_channel` object with an API `id` like `slch_011CZkZmRt4vNq8sHbYw2KdX`. In Python:

```python
client = anthropic.Anthropic()
client.beta.organization.claude_tag.slack_channels.create(
    slack={"workspace_id": "T01ABCD2EFG", "channel_id": "C05HJKL6MNP"},
    settings={"instructions": "Answer in the language of the question."},
)
```

This is channel setup in the Claude Tag API, the beta through which Claude Enterprise organizations configure Claude in Slack.